# Code review: retention settings for the Claude apps gateway

A pull request writes the default retention values into the `admin:` block of `gateway.yaml` and annotates them.

```yaml
admin:
  spend_retention_months: 13    # per-developer counters only
  audit_retention_days: 365     # who changed which cap
  identity_retention_days: 90   # counted from last activity
  # all six tables expire nightly, so offboarding needs no action
```

**On `spend_retention_months`.** The value matches the default, but the comment is too narrow. From gateway v2.1.316 this setting also governs `pooled_spend`, the table that records, in cents, each group's monthly spend against its pooled budget.

**On `audit_retention_days`.** No change is needed. It controls `admin_audit`, the mutation trail for spend limits, and 365 is the default.

**On `identity_retention_days`.** The comment describes only one of two tables. For `principal_emails`, which stores each principal's last-seen email, display name and identity provider (IdP) groups, the 90 days do run from last activity. From gateway v2.1.317 there is also `principal_groups`, which lists the IdP groups in each principal's tokens by UTC day, and its window runs from the row's day. Both tables contain PII.

**On the final comment.** The count is right: the gateway keeps `spend`, `spend_limits`, `admin_audit`, `principal_emails`, `principal_groups` and `pooled_spend`. The rest is wrong. The sweep that enforces retention runs hourly. It also has no window to apply to `spend_limits`, where caps stay until deleted via the API. When a developer leaves, their spend and identity rows age out, but an admin should still remove any per-user cap with `DELETE /v1/organizations/spend_limits/{id}`.

Requested changes: correct the first and third comments, and replace the last one.